**Q: My analyst session in the Research Desk workshop failed right away, and Setup says my EDGAR identity is missing. I suspect those are connected. Correct?**

Probably so. In Anthropic's Research Desk workshop (`anthropics/cwc-workshops`, built on Claude Managed Agents), an analyst session that fails immediately usually has an EDGAR identity problem or a networking problem. The identity is the contact email EDGAR requires on automated requests, and the SEC rejects anonymous ones. Open the session's first error event through its Console link to see which it is.

Both the API credential and the EDGAR identity are read from the server's environment. When Setup shows either as missing, set `ANTHROPIC_API_KEY` and `EDGAR_IDENTITY` in `.env.local` and restart `npm run dev`.